The effort parameter is the main control over reasoning and request cost on Claude Opus 5.5 and Claude Sonnet 5.6. Both models keep adaptive thinking on at all times, so the amount of thinking is steered by the effort level. In the Messages API it goes in `output_config.effort`, shown here in Python:

```python
import anthropic

client = anthropic.Anthropic()

response = client.messages.create(
    model="claude-opus-5-5",
    max_tokens=4096,
    messages=[{"role": "user", "content": "Compare two ways to paginate a REST API"}],
    output_config={"effort": "medium"},
)
```